An insights lead at a cosmetics company needs every claim in a research report to point back to the right moment in an interview, and he doubts that an AI tool can do that reliably. Quillit, Civicom's qualitative research product, generates citations, meaning references to transcripts and video recordings, using Claude. Quillit Product Manager Jason Deniega gave the numbers in Anthropic's case study: "Before using Claude 3.5 Sonnet, our accuracy rating for citations was around 60-70%. After that, it was between 89-98%." The figures are Quillit's own rating of its citation accuracy. Deniega called this level of precision "crucial for our clients' confidence in the insights they receive."